**Q: Our wrapper skips prompt caching for anything under 1,024 tokens. Should that threshold change for Claude Sonnet 5.6?**

Yes, lower it to 512 for that model. The minimum cacheable prompt, meaning the shortest prompt that can be cached, depends on the model:

| Model | Minimum cacheable prompt |
| --- | --- |
| Claude Sonnet 5.6 | 512 tokens |
| Claude Sonnet 5, Sonnet 4.6, Sonnet 4.5, Sonnet 4 | 1,024 tokens |
| Claude Haiku 4.5 | 4,096 tokens |

Your 1,024 figure matches the older Sonnet models. Left unchanged, it would skip prompts of 512 to 1,023 tokens that Claude Sonnet 5.6 can cache. If the wrapper serves several of these models, set the threshold per model.